**Where to edit when federated Terraform lands in the wrong Claude workspace**

Say your federation rule applies to both a staging and a production workspace, and the Anthropic Terraform provider is acting in the one you didn't intend. Changing `workspace_id` in the provider block won't redirect it. The setting to change has the same name but lives in the profile file, and it decides the workspace whenever a rule covers more than one or all workspaces. With a single-workspace rule, the rule alone decides. All of this describes a federation profile, provided `org:admin` isn't its only OAuth scope.